A school-bus routing company answers parent emails with Claude through Microsoft Foundry (hosted on Azure). Staff currently paste any declined email into a second model by hand. The developer wants the SDK to do that step, and is also considering a switch to Claude Opus 5.6.

Client-side fallback replaces the manual step. It is beta SDK middleware, set once on the client, that retries a refused Messages API request on the next model in a list. Microsoft Foundry (hosted on Azure) has the shortest list of any platform, five models:

- Claude Opus 5.5
- Claude Opus 5
- Claude Sonnet 5.6
- Claude Sonnet 5.5
- Claude Haiku 5.5

Claude Opus 5.6 isn't among them, nor is any Claude Fable or Claude Mythos model. The developer keeps the email assistant on one of the five. Microsoft Foundry (hosted on Anthropic) lists twelve models, Claude Opus 5.6 included.